Luis freelances for three clients and keeps each project in its own folder. His list of background Claude Code sessions mixes them all, sorted by whether they're working or waiting, so he has been prefixing session names with client initials to tell them apart.

Agent view, the research-preview screen opened with `claude agents`, can sort them by project for him. By default it groups sessions by state, under headers such as `Needs input`, `Working` and `Completed`. Pressing `Ctrl+S` groups them by directory instead. The choice persists across runs, so Luis sets it once and it's still in place the next time he opens agent view.

In directory grouping he doesn't lose sight of state: each row's summary opens with the session's state as a colored word, such as `Needs input`.